"Do we have to spend months talking first?" asks Hye-jin, a platform engineer. She and two colleagues from other companies already know what they want to build for the Model Context Protocol (MCP): a specific reference implementation for a problem many developers recognize. She assumed they had to start a discussion-only group before anything else.

That step is optional. In the usual MCP path, an interest group frames a problem and a working group solves it, and earlier discussion in an interest group does help when a working group is being formed. It is not required, though. Someone with a clear deliverable may propose an MCP working group directly, so Hye-jin can go straight to a proposal. The other formation steps still apply: the group and its Leads need sponsorship, and the proposers then submit a charter.